**Before I build file uploads and agent creation into our app: will the `AnthropicInferenceAccess` policy we already use on Claude Platform on AWS allow those?**

It will not. `AnthropicInferenceAccess` is a managed policy for running synchronous and batch inference, plus reads through `Get*` and `List*`. It leaves out:

- file creation or deletion
- skill management
- user profile management
- workspace mutation
- encryption key management
- telemetry destination management
- any Claude Managed Agents write action (create, update, archive, delete, process or rotate)

So your app could download an existing file through `GetFile`, yet uploading with `POST /v1/files` needs `CreateFile`, which this policy lacks. For the agent work, `AnthropicLimitedAccess` adds every Claude Managed Agents action on top of the inference actions.